# Frequently asked questions: version headers and parameter names in the Compliance API

**Must every Claude Compliance API request carry `anthropic-version`?**

Send it on every request, set to an available API version. Only some endpoints, the Security posture endpoint among them, answer a missing header with a 400 `invalid_request_error` reading `anthropic-version: header is required`. A client that never saw this message on one endpoint can still meet it on another.

**What happens when the header is present but wrong?**

All endpoints refuse it. An empty value, or one that is not an available version, produces a 400 `invalid_request_error` that quotes what was sent:

```text
anthropic-version: "2026-10" is not a valid version
```

**Will an endpoint skip a query parameter that it doesn't recognize?**

No. An undefined parameter fails the request with a 400 `invalid_request_error` that names it. When the name is close to a real one, because brackets replaced a dot or a `[]` suffix is missing, the message proposes the defined name:

```text
Unknown query parameter: 'created_at[gte]'. Did you mean 'created_at.gte'?
```

**How are parameter names spelled?**

A range filter puts a dot between the field and the comparison, as in `created_at.gte`. An array filter ends in `[]`, as in `activity_types[]`. Pagination uses `after_id`, `before_id`, or `page`, and the endpoint determines which. The Compliance API reference page for each endpoint lists its names.

**Are brackets ever correct in a range filter?**

Yes, in the Safety Cases API, whose range filters look like `updated_at[gte]`. A helper that formats filters for both needs to know which API it is addressing.